**Timing information for a session thread**

*Do I have to subtract created_at from updated_at to get timing for a Managed Agents thread, or does the API report it?*

The Claude API reports timing directly. In the example response for List Session Threads (`GET /v1/sessions/{session_id}/threads`, Managed Agents beta), every thread carries a `stats` object with three values in seconds:

```json
"stats": {
  "active_seconds": 0,
  "duration_seconds": 0,
  "startup_seconds": 0
}
```

The fields are `active_seconds`, `duration_seconds` and `startup_seconds`, all shown as 0 in that example. `stats` is a top-level field of the thread, next to `status` and `usage`. The name `active_seconds` also appears inside the thread's `usage` object, while `duration_seconds` and `startup_seconds` appear only under `stats`, so use the full path, such as `stats.duration_seconds`, when you read them.